A DevOps consultant has two days on site with a client. The one person who can approve the Slack side of the project won't be back until next week, and she fears the visit will be spent waiting.

If the project is Anthropic's On-Call Kit (anthropics/oncall-kit), she can start anyway. The kit's setup runs in numbered phases, and Phases 0–3 can be run from a local Claude Code session in the repo before Claude Tag, the @Claude that lives in Slack channels, has been provisioned at all. No admin is needed for those phases.

The provisioning described in TAG-SETUP.md has to be done before Phase 4. She can open Claude Code in the repo, work through Phases 0 to 3 during the visit, and send the Claude org Owner the provisioning request in the meantime.